**Q: I dragged the install link into Blender for the Claude connector add-on, clicked allow on some prompt, and... no add-on. What did I miss?**

You need to drag the link a second time. Installing the add-on for Claude's Blender connector takes two drags of the same link:

1. Open the Blender MCP Server page in a browser alongside Blender.
2. Drag the install link from that page into the Blender window. Blender prompts you to add the lab extension repository, and you must allow it.
3. Drag that same link into Blender again. This second drag is what installs the add-on.

The prompt you accepted only added the repository, so you are at step 3. The Blender connector also has to be added in Claude Desktop.